**Briefing: what the Claude Code diff mod holds back**

The diff mod, the plugin behind Claude Code's `/diff` pane, runs git itself, and git obeys a repository's own settings, which can start other programs. Two safeguards limit what it runs and shows.

**Filter drivers.** In the bundled build, each git command that may read the working tree first switches off the filter drivers named in the repository's own config, under any of these conditions:

- the sandbox is on, was asked for in any settings tier, or ran this session;
- the session is in scrub mode;
- the cloud, Remote Control, or a runner other than the self-hosted runner started the session;
- Desktop withholds the folder's settings;
- a settings file in any tier can't be read.

Under those same conditions the command is skipped entirely when the config can't be read in full, carries an `includeIf` other than `gitdir:` or `gitdir/i:`, names a git-lfs extension, or names a driver that can't be switched off. A file governed by a disabled driver displays `No diff content`: its hunks would compare the file's plain text with the form git stores. The bundled build has a kill switch that removes this protection, and with it git runs the repository's filter drivers.

**Read rules.** Matching the built-in panel, the pane omits files covered by a `Read` deny rule and tallies them as read-denied. Files whose rules can't be checked are also omitted, and are counted as not shown. The ask button, which sends a file's hunks with the next prompt, attaches files of the repository currently shown; for a file that may lie elsewhere, it reports that the file can't be attached.